**How does adding a smarter model save money?**

*I'm honestly puzzled. If I bring a higher-intelligence model into the request, how much does it write, and where would any savings come from?*

The advisor writes fairly little. With the Claude API's beta advisor tool, a faster and cheaper executor model does the task and consults a higher-intelligence advisor model for a plan or a course correction. That advice typically runs 400 to 700 text tokens. With the advisor's thinking counted, the usual total is 1,400 to 1,800 tokens.

Savings arise because the advisor never produces your full final output. The executor generates that output, and it is billed at the executor's lower rate.